**My router moves chats from Claude Mythos 5.2 to a different model mid-conversation and nothing errors. So the earlier reasoning carried over?**

A successful response doesn't show that. According to the November 9, 2026 launch notes, no other model read the thinking blocks (the reasoning content in a response) produced by Claude Fable 5.2 and Claude Mythos 5.2. On a switch to another model, the API dropped those blocks and returned no error.

This was one of four changes from Claude Fable 5.1 that could break code, and the only one that didn't produce a 400 error. Error monitoring won't reveal it, so design the router on the assumption that the next model continues without those thinking blocks.